A reseller, a router or a gateway that passes Claude on to outside customers is in the same position as any company that offers Claude in its product or service to people beyond its own staff. All of them are the intended audience for user profiles, which let Anthropic tell each customer's Claude API requests apart. Requests that a company makes for its own usage fall outside this need.